# `expectedName` when moving an `allowedPluginMarketplaces` entry in Claude Desktop

`allowedPluginMarketplaces`, the Claude Desktop managed key that lists allowed plugin marketplaces, changed in v3.6556.1 (2026-10-22). Moving an entry to a new source began keeping its installed plugins when the new entry's `expectedName` is the old marketplace's name and is set in the same change. The protection has a limit: plugins that the marketplace takes from another repository are still uninstalled.